# Briefing: how sec-default guards what the model reads in Claude Code

Claude Code's sec-default mod, the security default for organizations, sends certain events past the user tier, where the plugins a person installs sit, so those plugins cannot alter them.

**Settings hooks.** All `classic.*` events skip the user tier. The organization's settings hooks see the engine's input, and their answer stands.

**Prompt content.** At `prompt.section`, `prompt.context`, `prompt.attachment`, `skill.prompt` and `attribution.text`, a person's plugin cannot reword managed CLAUDE.md, rules, policy skills or what the engine injects beside them. It keeps `prompt.submit` and its additive context. One gap remains: a person's plugin or settings can set `CLAUDE_CODE_DISABLE_CLAUDE_MDS` or `CLAUDE_CODE_SAFE_MODE`, and their settings alone can set `CLAUDE_CODE_SIMPLE`. Then no CLAUDE.md loads, the managed one included.

**The system prompt's shape.** At `prompt.compose`, a person's plugin cannot drop, reorder or rewrite a section, change the facts the list of sections is composed from, or answer a list of its own. The engine raises this event only when some loaded plugin hooks it, so wherever sec-default is seated, every render of the system prompt runs the chain.

**Rows entering the conversation.** At `session.append`, four kinds of row are kept as made:

- rows the engine injects for the model (the `attachment` and `hook-context` doors)
- a compaction's rows (the `compaction` door)
- a skill's body as the Skill tool hands it over (the `tool-message` door, that tool's rows alone)
- notes that an organization's plugin appends

Any other row passes as the chain leaves it. That includes prompts, responses, tool results, a person's plugin's notes and notes the engine itself makes, such as a Stop hook's feedback.